Building a call queue in Zoom Phone and giving it members and numbers uses APIs that are absent from the `phone:write` list. The same holds for "Create a shared line group", "Update a shared line group" and "Delete a shared line group", for managing monitoring groups and call pickup group members, for "Add a call handling setting" and "Update a call handling setting", and for updating an auto receptionist policy. In the classic scopes reference of the Zoom plugin for Claude (anthropics/knowledge-work-plugins), these APIs sit under the classic OAuth scope `phone:write:admin`.